A developer who is planning request volume for an agent application needs two numbers: how often the organization creates resources and how often it reads them. Claude Managed Agents (beta) measures these separately. Creation calls are capped at 300 per minute and read calls at 1,200 per minute, with the organization as the unit being counted. These two caps are the Managed Agents endpoint rate limits.